A receiver of MCP event webhooks can check signatures with an existing verifier library in most languages, because the deliveries follow a published format. Each one uses the headers `webhook-id`, `webhook-timestamp` and `webhook-signature`, with `v1,` marking an HMAC signature, `whsec_` marking a secret, and several signatures allowed during rotation. An asymmetric path is already defined as `v1a,`. That format is Standard Webhooks, taken as a profile by the Model Context Protocol's Events Extension (SEP-3415, Final, created 2026-10-05). Relying on an outside community specification is the acknowledged trade-off, judged acceptable for a small, stable document that can be pinned.